An accountant at a digital-asset firm inherited a long query that is supposed to total holdings across several chains in dollars. It joins multiple tables, it runs slowly, and one of the totals looks wrong.

The Allium plugin for Claude includes the sql-expert agent for work like this. According to Allium's listing in the Claude marketplace, sql-expert writes, debugs or optimizes SQL against Allium's blockchain data. The listing says to trigger it for anything beyond a single-table lookup, naming joins, CTEs (common table expressions, named subqueries), window functions, multi-chain logic and USD pricing. The accountant's query involves joins, several chains and dollar values, so it fits. Finding the wrong total is a debugging task and the slowness is an optimization task, and both are within what sql-expert is for.